An operator of the openshell-policy reference for Claude Managed Agents has one way to adjust what a kind of agent starts with and another to halt sessions. For the first, a proved change to a profile's starting grants is printed as a diff and is written when `--apply` is given; the commands, run by hand, are `agentpolicy promote` and `agentpolicy shrink`. For the second there is an on-demand kill switch, whose path the reviewer's circuit breaker shares. Its commands are `agentpolicy stop` and `agentpolicy resume`.